**Giving a stdio MCP server its variables and directory**

A stdio MCP server may need an API key in its environment or may expect to run from its project folder. Because the MCP Inspector launches such a server as a process, both can be supplied on the Inspector's command line:

```bash
mcp-inspector -e API_KEY=abc123 -e REGION=us-east-1 --cwd ~/projects/my-server \
  node build/index.js
```

Environment variables go in as `NAME=value` pairs after `-e`, repeated once per variable, and the working directory follows `--cwd`.